**One request, several models' limits**

A single Claude API call can draw on more than one model's rate limits. If `claude-fable-5` declines and `claude-opus-4-8` answers, each attempt counts toward the limits of the model that ran it. Should sticky routing send a later turn directly to `claude-opus-4-8`, only that model's limits are affected. An attempt stopped by a rate limit registers as one request with zero tokens used. This accounting applies to server-side fallback, the beta feature that retries refused requests on another model.